**Q: Our UI lets people edit a message from five turns ago and carry on from there. We pass the full history, thinking blocks included, to Claude Haiku 5.5. Problem?**

It is a problem. On Claude Haiku 5.5, changing earlier turns of a conversation invalidates thinking blocks, the content blocks of type `thinking` that appear in the model's responses. This is a breaking change from Claude Haiku 4.5.

The rule is conditional: if you send thinking blocks back, keep the conversation append-only. Append-only means that new turns go on the end and earlier turns stay exactly as they were. An edit feature that rewrites an old message and then returns the existing thinking blocks breaks that rule, so it needs redesigning before you move it to Claude Haiku 5.5.